# Troubleshooting: Claude Code ignores Claude Models on Google Cloud (Anthropic managed)

**Symptom.** You configured Claude Code for Claude Models on Google Cloud (Anthropic managed), the Claude API that Anthropic runs through your Google Cloud project. Claude Code asks you to log in, or the `API provider` line in `/status` doesn't contain `on Google Cloud`.

**Checks.**

1. Confirm that `CLAUDE_CODE_USE_ANTHROPIC_GOOGLE_CLOUD` is `1`.
2. Run `claude --version` and confirm that it prints 2.1.307 or later.
3. Remove `CLAUDE_CODE_USE_BEDROCK`, `CLAUDE_CODE_USE_FOUNDRY`, and `CLAUDE_CODE_USE_ANTHROPIC_AWS`. Look in your shell and in your settings files, because either place can hold them.

In the shell, step 3 looks like this:

```bash
unset CLAUDE_CODE_USE_BEDROCK CLAUDE_CODE_USE_FOUNDRY CLAUDE_CODE_USE_ANTHROPIC_AWS
```

`CLAUDE_CODE_USE_VERTEX` is absent from that command on purpose, because it can stay set.

Restart Claude Code after every variable change, then run `/status` and confirm that the change appears. If it doesn't, the Claude Code documentation covers the case under "A value you set is ignored".

**Related errors about missing identifiers.**

- `No workspace ID found`: set `ANTHROPIC_GOOGLE_CLOUD_WORKSPACE_ID` to your workspace ID, which starts with `wrkspc_`, and restart Claude Code. The message mentions a `workspaceId` constructor option. Ignore it, since it serves developers who call Anthropic's SDK from their own code.
- `No project was given`: set `ANTHROPIC_GOOGLE_CLOUD_PROJECT` to your Google Cloud project ID and restart Claude Code.